Whether you can disconnect Claude Desktop from a Windows remote machine mid-task depends on the SSH server that machine runs. Stay connected for the whole Claude Code task unless you know that the server allows a program to outlive the connection that launched it. One server and version keeps an SSH session's task going once the connection closes: Microsoft's OpenSSH Server 9.5.